A chat thread or email chain can run long enough that the outcome gets buried, and nobody can quickly say what was agreed, who is responsible for the follow-ups, or which questions remain unanswered. Claude Cowork can condense such a conversation into a decision log entry covering exactly those points. The Claude Academy walkthrough for this job is called "Thread to decision doc", and its listed time is about 10 minutes.